Passing `model` as an ordinary argument works on Claude Models on Google Cloud (Google managed), even though the endpoint URL is what names the model there, and no `anthropic_version` has to be written by hand. The reason is the Anthropic SDK, which puts the model into the URL and sets the version to the API version it uses with the Claude API. This Python call needs a project with data sharing on or zero data retention approved for Claude Opus 5.6, or it returns a 403 error.

```python
from anthropic import AnthropicVertex

client = AnthropicVertex(project_id="MY_PROJECT_ID", region="global")
message = client.messages.create(
    model="claude-opus-5-6",
    max_tokens=1024,
    messages=[{"role": "user", "content": "Hey Claude!"}],
)
```